**The log shows a gateway error and nothing else**

An aquarium's developer pushes a new build of a tank-maintenance plugin, and the call dies with a server error. Her habit from other systems is to press "run" again.

The Plugins API on Claude Platform calls for a lookup first. An upload that ends in a `5xx`, never gets a response, or returns an error that might follow her own retry may have been stored already. Endpoints accept no `Idempotency-Key`, so a repeat can save the same files twice, and a single version cannot be deleted.

If she called Create a version, she lists the plugin's versions and looks for hers. If she called Create a plugin, she resends the create and reads the answer. One `5xx` needs no lookup: `503` with `error_code: "registration_pending"` means that the files were stored.